A school's technology coordinator switched off promotional mail about Claude for the staff. A week later the principal, who is an Owner of the organization, forwards a message about new features, and a teacher mentions an account notice. The coordinator wonders whether the change held.

The Compliance API shows the enforced state as `email_updates_from_anthropic_enabled`, returned by `GET /v1/compliance/organizations/{organization_id}/settings`. It matches the admin setting "Email updates from Anthropic" and reports whether the organization allows Anthropic to email its members about new features, tips and offers.

Both messages are compatible with a false value. The setting does not apply to Owners and Primary Owners, which covers the principal. Nor does it apply to other email, such as account notices and event invitations, which covers the teacher. The value also does not reflect a member's own choice to unsubscribe.